While prototyping a recipe-suggestion app, Dario plans to paste his secret key straight into the source file, since he assumes the client must be handed one. He then has to remember to strip it out before every commit.

The Anthropic SDKs make that workaround unnecessary. For a first Claude API call, the client is built with empty parentheses:

- Python: `anthropic.Anthropic()`
- TypeScript: `new Anthropic()`
- C#: `new AnthropicClient()`
- Go: `anthropic.NewClient()`

Credentials come from outside the code. If the environment variable `ANTHROPIC_API_KEY` is set, the SDK reads it automatically:

```bash
export ANTHROPIC_API_KEY="sk-ant-..."
```

When that variable is not set, the SDK uses the sign-in saved by `ant`, the Claude Platform command-line tool:

```bash
ant auth login
```

Signing in with the CLI is the recommended route for local development, so Dario runs that command and deletes the pasted key.